A landscaping company brought its own signing authority to the connection serving its job-estimate tools. A fix now calls for the initialization step to run again on a healthy deployment, and the developer needs the right switch.

With your own certificate authority (CA), a Claude Enterprise MCP tunnel on Helm runs setup again through a flag. When neither the first install nor an upgrade failed, the developer leaves the release installed, applies the change, and adds `--set setup.force=true` after `-f values.yaml`.

Argo CD uses a different value:

1. Set `setup.skip: false`.
2. Start a full sync.
3. With your own CA, set `setup.skip` back to `true`.

On both tools, the `mcp-tunnel` Secret is kept, because it can hold a CA already on the tunnel. Setup doesn't run with your own server certificate, and research preview tunnels need release 3.0.0 or later.